**Is there a rule for finding types, or do I memorize each path?**

*I've written Rust for years but I'm new to the `anthropic` crate. I'm about to use vaults in Claude Managed Agents and would like to stop hunting for imports.*

There is a rule. Take the resource name from the method, `client.beta().<resource>()`, and its types live in `anthropic::types::beta::<resource>`. For vaults, `client.beta().vaults()` pairs with `anthropic::types::beta::vaults`. Likewise `client.beta().agents()` pairs with `anthropic::types::beta::agents`, and `client.beta().environments()` with `anthropic::types::beta::environments`.

The rule gives you the module, and it stops there. For the exact type names inside a module of this beta API, read the crate's `api.md` and its source code instead of guessing from the names you have seen elsewhere.